**Q: Checking my notes on the Customer Support plugin in anthropics/knowledge-work-plugins: HubSpot is the CRM it includes, and Salesforce is an alternative. Correct?**

Yes, that's right, and there is one more alternative to add. For the CRM category, the Customer Support plugin includes the HubSpot server and lists two other options, Salesforce and Pipedrive. Plugin files refer to this category with the placeholder `~~CRM`, which stands for whichever CRM tool the user connects. One detail can cause confusion, because the HubSpot name turns up twice in the plugin's `CONNECTORS.md`. HubSpot is the included server for CRM, while HubSpot Service Hub is listed separately as one of the other options in the support platform category.